The Message Batches API, the Files API, the Skills API, the Token Count API, the Messages API web search tool and families of models each have a rate-limit group type in the public beta Anthropic Terraform provider. Their nested attributes are, respectively, `batch`, `files`, `skills`, `token_count`, `web_search` and `model_group`, and every one carries an `id`. All six sit under `items.group` in the `anthropic_rate_limits` data source.

```hcl
data "anthropic_rate_limits" "search" {
  group_type = "web_search"
}

output "web_search_group" {
  value = data.anthropic_rate_limits.search.items[0].group.web_search
}
```